For a permanent, embeddable preview URL through Cowork's Canva connector, the MCP tool is `export-design`. A per-page thumbnail comes from `get-design-thumbnail`; it is more stable than the thumbnail in an autofill response, but it is not permanent. When only metadata is needed (title, owner, page count, thumbnail), `get-design` supplies it. Uploads go through `upload-asset-from-url`, which accepts one URL per call and returns an `asset_id`. These are the MCP equivalents to direct REST listed in the Canva reference of canva-creator, a skill in Anthropic's small-business plugin.